Workflow runs are how the server executes workflows in Claude Managed Agents (beta). A workflow is a program, written by the agent, that runs many agents in phases and combines their results, and one background execution of it is one workflow run. You can read each thread in the run. The agent, however, can't send follow-up messages to those threads, and the server archives every one of them by the end of the run.